**PowerShell tool defaults on Windows with Git Bash**

The PowerShell tool in Claude Code, a preview feature that runs PowerShell commands natively, has a default that varies by account type on Windows machines where Git Bash is installed. It is on by default for claude.ai and Console accounts. In Amazon Bedrock, Google Cloud's Agent Platform and Microsoft Foundry sessions, setting `CLAUDE_CODE_USE_POWERSHELL_TOOL=1` enables it. Setting the same variable to `0` turns the tool off.